**An onboarding step that no longer appears**

Helen trains new hires and keeps a written setup guide for Claude Code. One step tells people to accept a consent prompt before using auto mode. A recent hire reported that no such prompt came up and asked whether his installation was broken.

The guide was out of date. Claude Code 2.1.152 (May 27, 2026) removed the opt-in consent requirement for auto mode, so Helen can delete that step.

One separate opt-in came shortly after. Claude Code 2.1.158 (May 30, 2026) made auto mode available on Bedrock, Vertex and Foundry for Opus 4.7 and Opus 4.8, and that release had users on those platforms opt in by setting `CLAUDE_CODE_ENABLE_AUTO_MODE=1`.